Marcus, a freelance web developer, uses Claude Code in VS Code for most of his projects. One workspace holds only his personal notes, and he has no use for the assistant there. His habit has been to switch the whole extension off and on as he moves between windows.

VS Code can turn the Claude Code extension off for a single workspace. With the notes workspace open, Marcus goes to the Extensions view and selects **Claude Code**. He opens the dropdown on the **Disable** button and picks **Disable (Workspace)**. That turns the extension off for the current workspace. Like the plain **Disable** action, it is different from **Uninstall**: disabling keeps the extension installed, whereas uninstalling removes it.